**`CLAUDE_CODE_NO_FLICKER`**

`CLAUDE_CODE_NO_FLICKER` is an environment variable that turns on fullscreen rendering in Claude Code, as an alternative to running `/tui fullscreen`. Set it before Claude Code starts. In screen reader mode, Claude Code keeps rendering plain scrolling text except in attached background sessions.

Bash and Zsh:

```bash
CLAUDE_CODE_NO_FLICKER=1 claude
```

PowerShell:

```powershell
$env:CLAUDE_CODE_NO_FLICKER = "1"; claude
```

In `~/.claude/settings.json`:

```json
{
  "env": {
    "CLAUDE_CODE_NO_FLICKER": "1"
  }
}
```